**I'm the product manager, not the lawyer. Which of my plans make the promptable question urgent?**

*We offer our customers Enterprise Frontier Safeguards (EFS) through our Claude app.*

Check your plans against three situations. The first is wanting to serve end customers (your own customers) who aren't eligible. The second is a product that uses Claude in more than one way, such as a recap alongside a chat. The third is a planned change to what end customers can enter or see.

In those cases it matters most whether an offering is promptable (open-ended instructions and open-ended output) or non-promptable (instructions, output, or both reliably limited). The same three apply if you offer zero data retention (ZDR), which is relevant on certain models.